**`run(call)` always ends with a result event**

`run(call)` executes a custom tool, meaning client code that the agent called, in the Python reference client for Claude Managed Agents with async tools. Both outcomes produce text, and both are sent:

```python
try:
    text, is_error = run_custom_tool(call) or "(no output)", False
except Exception as error:
    text, is_error = f"{call.name} failed: {error}", True
send({
    "type": "user.custom_tool_result",
    "custom_tool_use_id": call.id,
    "content": [{"type": "text", "text": text}],
    "is_error": is_error,
})
```

`run_custom_tool` is your own function and `send` posts the event. The excerpt omits the approval check at the start of the `try` block. The failure string is read by the agent.